**Comparison: playlists, channel playlists, playlist videos and channel videos in Zoom Video Management**

Four sets of Zoom Video Management endpoints have similar names but separate granular OAuth scopes. The table follows the scope reference in the oauth skill of the partner-built Zoom plugin (anthropics/knowledge-work-plugins), which lists the scopes for each Zoom API endpoint. Every scope shown is also listed with an `:admin` suffix.

| What the endpoint acts on | List | Create or add | Update | Delete |
|---|---|---|---|---|
| Playlists themselves | `video_mgmt:read:list_playlists` | `video_mgmt:write:playlist` | `video_mgmt:update:playlist` | `video_mgmt:delete:playlist` |
| A channel's playlists | `video_mgmt:read:list_channel_playlists` | `video_mgmt:write:channel_playlists` | none listed | `video_mgmt:delete:channel_playlists` |
| Videos in a playlist | `video_mgmt:read:list_playlist_videos` | `video_mgmt:write:playlist_videos` | none listed | `video_mgmt:delete:playlist_videos` |
| Videos in a channel | `video_mgmt:read:list_channel_videos` | `video_mgmt:write:channel_videos` | none listed | `video_mgmt:delete:channel_videos` |

The first row covers List playlists, Create a playlist, Update playlist and Delete playlist. It is the only row of the four with an update endpoint.

Each of the other rows has three endpoints named List, Add and Delete: List, Add and Delete channel playlists; List, Add and Delete playlist videos; and List, Add and Delete channel videos. An Add endpoint maps to a `write` scope, the same verb that Create a playlist uses.

Two distinctions in the names are easy to miss. Delete playlist is listed under `video_mgmt:delete:playlist`, while Delete channel playlists is listed under `video_mgmt:delete:channel_playlists`. Similarly, Add playlist videos and Add channel videos both add videos, yet one uses `video_mgmt:write:playlist_videos` and the other `video_mgmt:write:channel_videos`.